**Q: What inputs does the Anthropic telemetry destination data source take in Terraform?**

The `anthropic_beta_telemetry_destination` data source in the Anthropic Terraform provider accepts two arguments. The required one is `destination_id`, a string holding the ID of the OpenTelemetry destination to read, in the form `tdst_...`. The optional one is `betas`, a list of strings to send in the `anthropic-beta` header. Those values are sent in addition to the provider's own `betas`, so they add to that list and don't replace it.

The smallest valid block sets only the ID:

```hcl
data "anthropic_beta_telemetry_destination" "example" {
  destination_id = "tdst_..."
}
```

Everything else in the data source's schema is read-only.